A `400` comes back when a request to create or update a Claude Platform user profile contains `enforcement_status` or `enforcement_actions`. You can't write those two fields, because they report Anthropic's restrictions and bans and Anthropic sets them. To record a decision you made yourself, such as marking an end customer's account `suspended`, use the separate field `external_user_details.account_status`.